Mariana builds the support dashboard for a writing platform that registers each of its end customers as a user profile in the Claude API. She wants a badge showing where each customer stands with Anthropic, and she worries about values her code has never seen.

The beta User Profiles API describes this with `BetaUserProfileEnforcementStatus`, Anthropic's enforcement status of a profile. It takes one of four values: `unrestricted`, `pending`, `restricted` or `banned`. Anthropic may add more, and a value the caller does not recognize should be read as `restricted`. Her badge logic therefore ends in that fallback:

```python
KNOWN = {"unrestricted", "pending", "restricted", "banned"}

def read_status(value):
    return value if value in KNOWN else "restricted"
```

With this function, a new status shows up on the dashboard as `restricted`, and the badge keeps working.